**`disableCommandPluginSources` in Claude Code**

`disableCommandPluginSources` is the Claude Code setting that administrators use to turn off `command` plugin sources. A `command` source is a type of plugin source in a marketplace's `marketplace.json` that obtains the plugin directory by running a shell command on the user's machine. Claude Code normally runs that command at install, at update, and once per session.